`CLAUDE_CODE_MAX_MCP_DESCRIPTION_LENGTH` is an environment variable added in Claude Code 2.1.280. Claude Code caps MCP tool descriptions and MCP server instructions at 2,048 characters, and this variable changes that cap. Its scope is the whole session: the new limit applies to every MCP server in the session, covering both the tool descriptions and the server instructions.

```
CLAUDE_CODE_MAX_MCP_DESCRIPTION_LENGTH
```